**Q: For the Claude Agent SDK email-agent demo, I planned two broad one-click buttons, "Send email" and "Archive emails," so that they cover every case. Is that the right design?**

No. Both labels are too generic for Actions, the one-click operations in the email-agent demo's chat interface, and should be avoided. An Action is meant to be precise and rich in context, tailored to the user's specific workflow instead of being a general operation.

A good replacement for "Send email" is "Send payment reminder to ACME Corp for Invoice #2024-001 (15 days overdue)", which names the customer, the invoice and how late it is. For "Archive emails", use something like "Archive newsletters from TechCrunch, Morning Brew, and Hacker News older than 30 days", which names the senders and the age cutoff.